**Q: Kepler Finance only covers SEC filings, right?**

No, its coverage is wider. According to Anthropic's April 30, 2026 article on the startup Kepler, the research platform's data also includes earnings call transcripts, IR presentations, consensus estimates and private data. The article reports that Kepler indexed 26M+ SEC filings, 50M+ public documents, 1M+ private documents and 14,000+ companies across 27 global markets, and that it did so in less than three months. SEC filings do have a central role: Kepler's retrieval layer pulls figures from verified SEC filings before it computes a result.